From Slack alert to investigation, pull request, human review and resolution: that is the path Carvana's SVP of Engineering and Analytics, Alex Devkar, said his company's teams follow. Three of them (retail science, verification, and wholesale platform) share the same starting point, since each receives its first alerts in Slack. The channels carrying production monitoring warnings are watched by Claude Tag, which starts an investigation automatically when a warning appears.